To assemble a deployment step in one go, Claude Code composes a command for Arjun that strings together many shell variables and nested command outputs. Arjun, a site reliability engineer, waits for results, but the command never starts:

```
This command's variables and substitutions expand to more text than the permission check reads, so it was not run
```

Claude Code's permission check reads a limited amount of text. When a command's variables and substitutions expand beyond what the check reads, Claude Code does not run the command. What matters is the expanded text, so a command that looks short on screen can still trigger the message. The fix is to ask Claude to use fewer or shorter variables and substitutions. Arjun replies, "Rewrite that with fewer substitutions and shorter variables."